Users of Noor's writing-assistant app click "remove" on an old conversation, yet it keeps showing up in their history list. Her removal code erased only the main transcript row.

The fix belongs in the optional `delete` method of her Claude Agent SDK `SessionStore`, the adapter that mirrors transcripts to her database. The SDK calls it from `deleteSession({ sessionStore })`:

```typescript
delete?(key: SessionKey): Promise<void>;
```

When the key is the main key, meaning it has no `subpath`, the deletion must cascade to all subkeys for that session, such as subagent transcripts. It must also remove the session's summary entry, so the session stops appearing in `listSessionSummaries`. Noor's leftover summary explains the stale list item.

A store may leave `delete` undefined. Deletion then becomes a no-op, which suits append-only backends but would not give Noor's users a working remove button.